Uploading an input file for a Claude Managed Agents (beta) session, or downloading one of its outputs, can be done through either `client.files` or the beta files namespace of the SDK. Listing a session's files by `scope_id` is the different case. That request has to carry the `managed-agents-2026-04-01` header, and supplying the header through `betas` is the only reason the list goes through `client.beta.files`.